**Q: I'm a developer and new to You.com. Does it help with code, and can I give it my own files?**

It does both, according to Anthropic's customer story on You.com. The platform has a coding assistance feature powered by Claude, which helps developers with code generation, debugging and explaining complex algorithms. The story says this feature is boosting developer productivity. As for files, You.com's interface lets users either upload files or conduct searches, and it returns synthesized responses drawn from multiple sources. Code is a long-standing use for the company: its 2021 integration of language models into search started with code generation for developer queries.